Three statuses describe cloud recording in the Zoom Video SDK for Web: `Recording` (in progress), `Paused` and `Stopped`. They belong to the type `RecordingStatus`, and an app receives one in the `state` field of a payload whenever the cloud recording state changes. The Zoom plugin, a partner-built Claude plugin in the anthropics/knowledge-work-plugins repository, names the event that delivers this payload `recording-change`.

```javascript
client.on('recording-change', (payload) => {
  console.log(payload.state);
});
```